Two fax APIs and six SMS-related APIs in Zoom Phone share one classic OAuth permission. Fax reading uses Download fax file and Get extension's fax logs. Text messaging uses Get SMS by message ID, Get SMS session details, Sync SMS by session ID, Get user's SMS sessions, List user's SMS sessions in descending order and List user's opt statuses of phone numbers. The partner-built Zoom plugin's Classic OAuth Scopes reference, in anthropics/knowledge-work-plugins, lists all eight under the scope `phone:read`.